Hana runs infrastructure for a small team and knows an old password is still written in one of the repository's files. A fix is under review, and she wonders whether the reviewer's report will repeat that password if an attack path leads to it.

The patch review brief in the Claude Security plugin for Claude Code has a direct instruction for the reviewer: "Name a credential by its file and line, never by its value."

It applies to the numbered lines that close the reviewer's reply, which have this shape:

```
1 | <kind> | <the request and the code it reaches>
```

When the path described involves a credential, the reviewer is told to give the file it sits in and the line number, and to leave out the secret itself. Hana can open that file at that line to see which credential is meant.